`items` is the read-only list returned by the `anthropic_beta_organization_webhooks` data source in the Anthropic Terraform provider. Each entry describes a webhook endpoint through nine read-only attributes: `created_at`, `description`, `disabled_reason`, `enabled_events`, `id`, `name`, `state`, `updated_at` and `url`. All of them are of type String except `enabled_events`, which is a Set of String, and `url` is additionally marked Sensitive.